# Four Claude Code commands for limit errors

When Claude Code stops on a limit, four slash commands cover much of the recovery.

## `/status`

Use it on `Request rejected (429)` to see whether the active credential is the expected one. An `ANTHROPIC_API_KEY` left in the environment can route requests through a low-tier key in place of a subscription.

## `/model`

This command helps in two cases. On `Request rejected (429)`, moving a high-volume scripted run to a smaller model eases the load; avoiding many parallel subagents also reduces concurrency, and the provider console shows the active limits if a higher tier has to be requested. After the Fable usage-credits consent prompt goes unanswered, `/model` switches the session to a model that doesn't bill usage credits. Someone who wants to stay on Fable and needs more time to answer can set `dialogExpiry` to a longer value or `"never"`.

## `/usage`

It displays the plan's usage windows and when each one resets. That matters for spend limit messages: if a window ran out, the message includes its reset time, such as `· your session limit resets 3:45pm`, and waiting until then restores access even though nobody raised the limit.

## `/usage-credits`

Usage credits pay for additional usage, and they can hit a spend limit. The command's effect depends on the plan.

| Plan | `/usage-credits` | Alternative on claude.ai |
| :- | :- | :- |
| Pro, Max, Ultra | A way to raise the monthly spend limit | Settings > Usage |
| Team, Enterprise | Sends the request to the admin | Organization settings > Usage, for those who manage billing |